**Modeling Claude Enterprise increase requests as a state machine. Which transitions exist?**

*I need to know whether a decided request can ever reopen.*

It can't. A spend limit increase request in the Spend Limits API has one of three `status` values: `pending`, `approved` or `denied`. The last two are terminal, so a request that reaches either one stays there.

Add one constraint per member as well: a member has at most one `pending` request at a time. Until that request is resolved, they cannot open a second one. Only `pending` blocks a new request, so a member whose earlier request ended as `denied` can submit a fresh one right away. The Spend Limits API is available to Claude Enterprise organizations only, not to Claude Console organizations.